Not every spend question needs an API call. If a total or a CSV file is enough and nobody wants to write code, a Claude Enterprise organization can skip the Usage and Cost Analytics API's beta project and project tag reports. Two things are worth knowing first: only certain periods are offered, and tags on chats and sessions are counted in the totals. The place to go is claude.ai/admin-settings/usage/projects, the spend by project or tag page in claude.ai.